A student named Amara asks Claude Code to set up her new laptop: add an alias to her shell startup file and her name to git's configuration. She had turned on automatic file edits, yet both changes stop for confirmation.

Both targets are protected files, which have their own write rule in every Claude Code permission mode. Her mode, `acceptEdits`, prompts for them. The list includes:

- Git files: `.gitconfig`, `.gitmodules`
- Shell startup files: `.bashrc`, `.bash_profile`, `.bash_login`, `.bash_aliases`, `.bash_logout`, `.zshrc`, `.zprofile`, `.zshenv`, `.zlogin`, `.zlogout`, `.profile`, `.envrc`
- `.mcp.json`, `.claude.json` and `.devcontainer.json`

Amara reads each proposed change and approves it at the prompt. Manual mode would prompt too, `auto` mode would send the writes to its classifier model, and `dontAsk` would deny them.